The Zoom plugin's Android versioning reference, part of a partner-built plugin for Claude, warns that the methods of the Zoom Video SDK change between releases: new ones are added and existing ones are renamed. It pairs the warning with a practice, which is to pin the SDK version, meaning fix it at a chosen version, for each release train.